`git reset HEAD~1` is the shell command for undoing a commit that Claude Code's `/ship` made before you canceled it. `/ship` can commit your work and then push it, and canceling ahead of the push doesn't remove a commit it already created. Running the reset undoes that commit and keeps your files:

```
git reset HEAD~1
```